**End of the `--kill-session-after-min` grace window**

When the grace window that follows the `--kill-session-after-min` limit ends on a Claude Code self-hosted runner (v2.1.260 or later), the runner terminates a session that is still on it, and any running turn's work is lost. A session can remain that long if, for example, its turn waits on an approval that a non-MCP tool requests while that tool runs, or on an MCP server's `elicitation/create` request. The window is 15 minutes by default. Self-hosted environments are in public beta on Team and Enterprise plans.